**Q: I'd love a written answer and a chart from one request, but how would I pull the plotting code out of the prose afterward? And can I just run it?**

The Claude Cookbook recipe "Using Haiku as a sub-agent" (published March 13, 2024) handles both in one prompt to Claude Opus 5.5. It asks for an answer to the question and for Python matplotlib code, adding the instruction "Enclose the code within `<code>` tags." Those tags act as markers: the recipe's `extract_code_and_response` function locates `<code>` and `</code>`, then returns the code between them separately from the prose that comes before.

Running it needs care. The recipe calls `exec(matplotlib_code)` on the extracted code purely for demonstration, and it warns that using `exec` on model-written code outside a sandbox is not good practice. In production, execute such code in a sandboxed environment.